The Federal Register API (federalregister.gov/api) is the default feed for any US federal regulator on a user's watchlist in Anthropic's regulatory-legal plugin, part of the claude-for-legal repository. The watchlist is the set of regulators the plugin monitors. The plugin's cold-start-interview skill describes the API as "the stable primary source for US federal agencies" and says that it returns structured data by agency, document type, effective date and comment deadlines.